A scheduled run begins without any memory of what previous runs did, so it cannot assume that it knows where a plant's dashboard lives. The Claude for Manufacturing plugin handles this with a two-stage search performed each time: the URL stored on the `## Dashboards` line of the Open work page comes first, followed by an `Artifact` `list` matching the exact title "<Site>: Operations Command Center". Creating a new dashboard is allowed only after both fail. This order opens the publish step of the `morning-plant-pulse` skill.